A technical writer reviewing example files for an internal training course opens a long document full of dollar caps, deadlines and denial codes. She wonders whether a colleague could mistake it for actual guidance on paying car insurance claims, and she wants to label it correctly before it circulates.

The document is `cost_optimization/assets/policy_manual.md`, a sample file in Anthropic's claude-cookbooks GitHub repository. It is written as an auto claims adjudication manual, meaning a rulebook for deciding whether and how to pay claims, for Acme Insurance, a made-up company. Everything quantitative in it is sample data, not real insurance rules. That covers the 75% of actual cash value total loss threshold, the $250 towing limit, the 5-business-day notice deadline and codes such as EXCL-07. Her label can say exactly that: a fictional manual kept as an asset in the cookbook's `cost_optimization` folder.